# Requirements specification: token verification in an MCP receiver

**Scope.** This specification covers an MCP server or gateway (the receiver) that accepts agent tokens from a self-hosted Claude Managed Agents server. An agent token is a short-lived JWT naming one agent. The issuer is the URL at which the server's operator publishes public keys.

**R1. Key set.** The receiver takes keys from `<issuer>/.well-known/jwks.json`. For the issuer `https://agents.example.com`, that is `https://agents.example.com/.well-known/jwks.json`. When the server sets `jwks_uri`, that URL holds the key set instead.

**R2. Signature.** The receiver selects the key whose ID equals the header's `kid` and verifies the signature under it. RSA keys use `RS256`.

**R3. Parties.** `iss` is identical to the issuer URL, and `aud` is identical to the receiver's own audience.

**R4. Time.** The moment in `exp` has not yet arrived, and `iat` does not lie in the future.

**R5. Kind of token.** The header has `typ` set to `agent+jwt`, and `token_use` is `agent`.

**R6. Permission.** An access rule allows `agent_id`. *Rationale:* a token for this audience can be requested by any agent's author, so R2 to R5 alone would admit unintended agents.

**R7. Combination.** Failing any one of R2 to R6 means that the request is refused.

**R8. Caller-dependent rules.** Where a rule relies on the caller that created the session, a tool call lacking `actor_sub` is refused. That claim can appear when single sign-on is used. It can be absent from tokens such as those of tool listings, those of subagent calls, and all tokens of sessions that the server API key created.